Halfway through filling in a field of a glossary panel, a technical writer wants the panel gone. Typing `x` only adds a letter to the field, and Esc puts her back at the prompt with the panel still on screen.

The panel is a pane drawn by a Claude Code mod, a plugin that adds its own interface. Two different keys apply while it has keyboard focus. Ctrl+X then X closes the pane, even while one of its fields has the focus, so that is the sequence she wants. Esc does something narrower: it returns keyboard focus from a mod's pane or band to the prompt.

If she would like Esc to dismiss the glossary as well, the mod's author can set `closeOnEscape: true`. With that option, Esc returns focus to the prompt and also closes the pane.